**Q: Is matching on event type and tool name enough before my TypeScript orchestrator runs a Linear query for a Claude Managed Agents session?**

Add a third condition. The orchestrator, your process reading the session's SSE stream, should also confirm that `evaluated_permission` is `'allow'` before it spends the host's key:

```ts
for await (const event of stream) {
  if (event.type === 'agent.custom_tool_use' && event.name === 'linear_graphql' && event.evaluated_permission === 'allow') {
    const result = await linear.request(event.input.query, event.input.vars) // host's key
    // reply with user.custom_tool_result
  }
}
```

The type check picks out custom tool calls, the name check picks out `linear_graphql`, and the permission check limits execution to allowed calls. This branch covers `allow` only. Events evaluated as `ask` or `deny` are handled separately and shouldn't run through it.